**When `purview_sensitivity_labels` is null**

`purview_sensitivity_labels`, the field of the Claude Compliance API's Get file metadata response that reports a file's Microsoft Purview sensitivity labels at upload, is null when no answer is available. One cause is that Anthropic had not enabled the field for the organization at the time the file was uploaded. For a project file the field is always null. A null value does not mean that the file had no label.